Reprise, a plugin whose Claude marketplace listing says it can inject demo data and capture screens for interactive product demos, has seven listed tools that begin with `injection_`. Going by the second word of each name, two are adapter tools, three are capture tools and two are dataset tools:

```
injection_adapter_read
injection_adapter_write
injection_capture_analyze
injection_capture_build
injection_capture_inspect
injection_dataset_add_sources
injection_dataset_create
```